Anthropic's buying agent, built on Claude Managed Agents (beta), changed the nature of the company's inbound sales, the requests that come in from people who want to buy Claude. Carl Johnson, a sales development leader at Anthropic, summed up the shift on September 30, 2026: "Not long ago, inbound was a queue our team couldn't keep up with. Now it's a conversation any buyer can start at any hour, and our reps spend their time more efficiently."